**Q: Does switching on US-only inference cost extra on Claude Enterprise? I figured it was just a toggle.**

It does change your usage rate. When a Claude Enterprise organization has the US-only inference setting turned on, its usage is billed at 1.1x standard API rates for Claude Opus 4.6, Claude Sonnet 4.6 and later models. In practice, usage on those models that would cost $100 at standard API rates is billed at $110. Your plan type makes no difference here, since the multiplier applies to self-serve and sales-assisted Enterprise plans alike. The 1.1x figure concerns usage charges, which Enterprise plans bill separately from the seat fee.